A very large set of changes can exceed what Claude Code's ultrareview accepts. The message depends on what was submitted. For a pull request, Claude Code includes its number and reports `PR #<N> is too large for ultrareview`. For a diff, the wording is `Diff is too large for ultrareview`. Both messages point to the same cause, which is ultrareview's size limit.